While drawing a data-flow diagram for a recipe-planning assistant built on Claude Managed Agents, a developer reaches the box for past conversations. He has assumed that each one vanishes when the agent finishes, and he has written no cleanup job.

That assumption is wrong. In Claude Managed Agents, which is in beta on the Claude API under the header `managed-agents-2026-04-01`, a session is a stateful resource. Its transcript stays stored until the developer deletes it. If he wants old transcripts gone, his app has to delete them.

The same diagram should show that Claude Managed Agents is not eligible for zero data retention (ZDR). One exception exists: self-hosted Managed Agents under Legacy ZDR. A deployment outside that case is not covered by ZDR.